Two engineers at a sales-coaching company disagree. Mei wants live text of meetings working quickly, while Daniel wants to handle every protocol message himself. The Zoom plugin's zoom-rtms skill, in the anthropics/knowledge-work-plugins repository, describes a route for each of them, since Zoom Realtime Media Streams (RTMS) can be implemented in two ways.

Mei's route is the `@zoom/rtms` SDK. The skill recommends it and calls it the fastest approach for getting meeting transcripts; the guide is `examples/sdk-quickstart.md`. Daniel's route is a manual WebSocket implementation of the raw protocol. For developers who need full protocol control, the skill marks `examples/manual-websocket.md` as the place to start.

The skill's comparison explains the split. The SDK handles WebSocket complexity, reconnects automatically and needs less code. The manual approach means more code and do-it-yourself reconnection, and it is best for custom requirements.